The systems administrator at a regional bank manages reusable Zoom Phone setting templates by hand and wants a small app to create, inspect, edit and list them. She needs the permission for each operation. The Zoom plugin for Claude supplies them in `skills/oauth/references/granular-scopes.md`, its reference in anthropics/knowledge-work-plugins that pairs Zoom API endpoints with granular OAuth scopes. Under Setting Templates it gives four endpoints:

```
Add a setting template:        phone:write:setting_template
Get setting template details:  phone:read:setting_template
Update a setting template:     phone:update:setting_template
List setting templates:        phone:read:list_setting_templates
```

Each is used with the `:admin` or `:master` suffix, so a full scope looks like `phone:write:setting_template:admin` or `phone:read:list_setting_templates:master`. Adding uses the write action and editing uses update, while listing has its own plural resource, distinct from the one for reading a single template's details.